An aquarium shop's fish-care bot sends the same three resends after every Claude refusal, whatever the refusal contains. The developer wants the list to depend on the response.

Recovery for fallback credit (a Claude Platform beta, `fallback-credit-2026-07-01`, which bills a token-carrying retry on another model at cache read prices) reads three signals. A `stop_details.fallback_credit_token` enables both retries that carry the token. A `fallback_has_prefill_claim` of `false` removes the one that continues the partial reply. Any `server_tool_use` or `mcp_tool_use` block removes the tokenless retry, which would rerun those tools. In Python:

```python
def continuation(content):
    blocks = [block for block in content if block.type != "tool_use"]
    if blocks and blocks[-1].type == "text":
        blocks[-1] = blocks[-1].model_copy(update={"text": blocks[-1].text.rstrip()})
    return {"role": "assistant", "content": blocks}


details = response.stop_details
token = details.fallback_credit_token
attempts = []
if token:
    if details.fallback_has_prefill_claim is not False:
        attempts.append(([*messages, continuation(response.content)], token))
    attempts.append((messages, token))
types = {block.type for block in response.content}
if types.isdisjoint({"server_tool_use", "mcp_tool_use"}):
    attempts.append((messages, None))
```